Version numbers of the `Anthropic` NuGet package, the official C# SDK for the Claude API, generally follow SemVer (Semantic Versioning) conventions. The word "generally" is a real qualifier. Under SemVer, a backward-incompatible change calls for a new major version, and the SDK follows that as a rule. Certain backward-incompatible changes, however, may be released as minor versions: those to undocumented but technically public internals, and those not expected to impact the vast majority of users in practice.